**The foundations sequence of the Claude Agent SDK cookbook**

The foundations sequence is a series of recipes in the `claude_agent_sdk` directory of Anthropic's claude-cookbooks repository, in which each recipe builds on the one before. It covers five areas:

- core fundamentals of the Python SDK: `query()`, `ClaudeSDKClient` and `ClaudeAgentOptions`
- tool usage patterns, from basic WebSearch to complex MCP server integration
- multi-agent orchestration with specialized subagents
- hooks for compliance tracking and audit trails
- integration with external systems via the Model Context Protocol (MCP)